Vibe.co gives Claude five kinds of audience to target when building streaming TV campaigns. According to its Claude marketplace listing, an advertiser can target their own CRM (customer relationship management) lists, website visitors, lookalikes, B2B (business-to-business) company lists, or Walmart Audiences. These options are available once the advertiser has connected the self-serve Vibe.co platform to Claude.